**Finding the workspace ID for Claude on Anthropic-managed Google Cloud**

A developer setting up Claude Models on Google Cloud (Anthropic managed) needs to know which Anthropic workspace to call, and the place to look is the Claude Console. Opening Settings, then Workspaces, shows the identifier. Without Console access, the way to obtain it is to request it from a person who does have access. The right value is recognizable by its first characters: a workspace ID begins with `wrkspc_`.